Kwame handles marketing for a furniture maker whose company has many approved layouts, and he needs the one meant for a square social post. On Canva Enterprise these layouts are brand templates, and the Canva API reference in the canva-creator skill of Anthropic's small-business plugin shows how to list them:

```
GET /brand-templates?query={keyword}&ownership=organization
```

The results are filtered to those whose `title` contains the asset-type keyword, such as "square post", "story" or "email header".

Four response fields matter. The `id` is passed to autofill, the call that fills a template and creates a design. The `title` is the human-readable name, and `thumbnail.url` is a preview image. The `dataset[].label` values are the autofill field labels, for example "Headline" or "ProductName". Reading brand templates is available on the Enterprise tier only.